`SESSION_NOT_FOUND` is an error code that version 0.3.352 of the Claude Agent SDK for TypeScript added. It appears as `code: 'SESSION_NOT_FOUND'` on the errors that three functions throw when the session was not found: `renameSession()`, `tagSession()` and `deleteSession()`. A handler can test a caught error for it:

```typescript
if (error.code === 'SESSION_NOT_FOUND') {
  // the session was not found
}
```